"Should my approval code send the extra money or the new total?" A developer at a podcast network on Claude Enterprise has producers asking for more monthly Claude usage, and her first draft sends only the top-up.

In the Spend Limits API, the `amount` given on approval is the requester's new per-user spend limit, so the code must send the total. It is a string in minor units of the billing currency: `"75000"` is $750.00 for USD. An increase request carries no requested amount, so the admin, or the admin's policy code, has to choose the figure.

```python
client = anthropic.Anthropic()

increase_request = client.beta.organization.spend_limits.increase_requests.approve(
    "slir_01AbCdEfGhIjKlMnOpQrSt", amount="75000"
)
```

This Python SDK call writes the limit and moves the request to `approved`. It requires an Enterprise Admin API key with `write:spend_limits` and works only for Claude Enterprise organizations.